Four tool names, all sharing the `ZohoMCP_` prefix, appear together on one Claude marketplace listing: `ZohoMCP_listTools`, `ZohoMCP_getSchema`, `ZohoMCP_getFeatures` and `ZohoMCP_executeTool`. They make up the tool list of a connector that lets AI assistants access and manage emails using natural language. The connector exposing them is the Zoho Mail MCP connector, also named the Zoho Mail MCP Server.